**I wrote a little tool that only runs on my own machine, with no hosting at all. What do I turn it into so Claude can use it, and where do I learn to build that?**

Make it a desktop extension, which is the connection type for self-built tools that run locally. Claude can then use it in Claude Desktop and Claude Code, though not on web or mobile. For instructions, read the MCPB guide, which covers building local connectors. The connector building docs serve the other path, remote connectors. That path would apply if your tool had a public URL, in which case you would add it as a custom connector available on all Claude surfaces.